Yuki keeps two Claude accounts, a Pro account for her consulting work and a Free one for hobbies. The overview of her month showed far fewer conversations than she remembered and said nothing about pottery glazes.

She had opened Claude's monthly recap (Reflect) in her consulting account. For someone with more than one Claude account, each account's recap covers that account only, so the pottery chats in the Free account aren't part of it. Within one account, chats from all devices are included.

To review her hobby use, Yuki opens the recap while using the other account, with memory on there. On the web or Claude Desktop, that is **Settings > Wellbeing**, then "View" under **Reflect** (**Settings > Reflect** in the older Settings layout). The recap is available on Free, Pro, Max and Ultra plans, not Team or Enterprise.